`page` and `next_page` handle pagination for List Session Thread Events, the beta Managed Agents endpoint in the Claude API at `GET /v1/sessions/{session_id}/threads/{thread_id}/events`. `page` is an optional string query parameter on the request. `next_page` is a response field holding an opaque cursor for the following page, for example `page_MjAyNS0wNS0xNFQwMDowMDowMFo=`. When no more results exist, `next_page` is null.